**Questions and Answers: Claude in Quantitative Research**

These answers draw on how Anthropic's guide "The AI Investment Firm" describes the use of Claude by quantitative researchers and analysts.

*What does Claude do before it builds a signal from a new dataset?*
In the signal-exploration workflow, Claude opens a session by checking the new dataset for gaps, survivorship, and point-in-time integrity. After that it explores feature-engineering ideas, codes the signal, writes the data-quality checks, and runs the backtest on historical data. The tear sheet, which summarizes the results, reports Sharpe, drawdown, and turnover.

*When agents produce signals, what controls apply to the scoring?*
In the agent-run research loop, an evaluator agent does the scoring. It uses multiple-testing controls along with a holdout set that the agents can't access.

*How quickly can a paper be replicated?*
With Claude Code, researchers get a first pass on the same day they hand the paper over. The guide says they used to defer replication until they had the bandwidth for it.

*Do analysts have to write the code for their analysis themselves?*
At the firms that have built in-house analyst assistants on Claude, analysts put their questions in plain English. The assistant then writes the Python, builds the charts, and iterates on the analysis. The guide says some firms have built these assistants.

*How do text archives become usable inputs?*
Systematic managers pair the analyst assistant with batch pipelines, which turn their archives of filings, transcripts, and news into features.